Waiting out a Zoom daily rate limit is attempted only when the reset lies in the future and less than 24 hours away. The wait is `new Date(retryAfter) - Date.now()`, where `retryAfter` holds the `Retry-After` header of a 429 response, whose presence is taken to signal a daily limit. The check is:

```javascript
if (waitMs > 0 && waitMs < 86400000) {
  await sleep(waitMs);
  continue;
}
```

Any other value leads to a thrown error beginning "Daily rate limit hit." This logic belongs to `callZoomAPI`, the backoff example of the Zoom plugin in Anthropic's knowledge-work-plugins repository.